A nonprofit's administrator runs a test on the link between Claude and Microsoft, and it comes back saying several tools lack approval. He only cares about a couple of them and doesn't want to chase permissions for the rest.

In the Microsoft 365 connector on Team and Enterprise plans, the **Test permissions** check leads straight to that choice. When tools are missing Microsoft permissions, **Fix tool permissions** opens; if it doesn't, he selects **Review errors**. There he keeps the tools the nonprofit wants and sets the others to **Blocked**, which means Claude can't use them through this connector for any member. He then selects **Continue** to move on to getting the permissions approved. If he decides to block every one of the tools, the button to select is **Done**.